**Q: Research came back thin during a SaaS contract review with the commercial-legal plugin. What are my choices?**

Four. When the configured legal research tool returns few or no results on a statutory override, the saas-msa-review skill in Anthropic's claude-for-legal repository has Claude report how many results came from which tool, say that coverage appears thin for the jurisdiction or rule, and offer these options:

1. Broaden the search query.
2. Try a different research tool.
3. Search the web, with results tagged `[web search — verify]`. These should be checked against a primary source before anyone relies on them.
4. Flag the point as unverified and stop.

The scripted message ends with "Which would you like?", and a lawyer decides whether lower-confidence sources are acceptable.